**Do I need to create a new Managed Agents agent every time a user starts a conversation? I'm on the PHP SDK.**

No. In Claude Managed Agents, an agent is a persistent object. You call `$client->beta->agents->create` one time, save the ID it returns, and hand that same ID to each later `$client->beta->sessions->create` call. A session is the individual run, and the agent is the stored definition that many sessions point to. With the Anthropic PHP SDK, where Managed Agents lives under the `beta` namespace, the per-conversation code looks like this:

```php
// $agentId and $environmentId were stored earlier
$session = $client->beta->sessions->create(
    agent: $agentId,
    environmentID: $environmentId,
);
```

Each new conversation gets its own session, while the agent ID stays the same across all of them.